**Q: If we run Claude through AWS Bedrock for sensitive legal matters, that turns off the safety monitoring, right? And is it the same thing as ZDR?**

No on both points. An in-tenancy deployment, meaning Claude used through AWS Bedrock or Google Cloud Vertex AI so that data stays in your own cloud environment, changes where the data resides and whom you contract with. It does not by itself switch off safety monitoring. Zero Data Retention (ZDR) is a separate option, offered to API customers on eligible endpoints and models as an alternative to the standard 30-day retention. Anthropic suggests that lawyers ask whether the sensitivity of a given matter calls for ZDR or for an in-tenancy deployment. Whether either one meets your obligations is a question for your own counsel.